**How to check the output of an `inspection-to-capa` run**

This procedure is for someone reviewing a completed run of `inspection-to-capa`, the Claude for Manufacturing skill that goes from a nonconformance report (NCR) to an 8D corrective-action report.

**1. Count the deliverables.** Expect the NCR in the plant's controlled template, a containment plan ordered by urgency, and a recurrence finding that says whether the previous fix held. After those come the ranked candidate causes with their discriminating tests, the drafted 8D, the evidence appendix and the redacted customer pack.

**2. Confirm that everything is in the reply.** The skill has Claude print every document in full, on the grounds that one held only on disk has been neither seen nor checked. A saved Word or Excel copy may accompany the reply but may not stand in for it, and `.txt` is never used. A record passed to another skill should be saved and summarised, with no raw YAML pasted. Any approver's name should have been asked for, not lifted from the account.

**3. Find the figures block.** It is required inside the evidence appendix. Every measurement, control limit, ratio and count is printed from the computation and listed with it, and the prose quotes the block, so that the two member skills cannot produce two different multiples of one limit.

**4. Read the Quality Register line.** The register is the Quality command-center page of open corrective actions. One run leaves one row, keyed `<site>_<ncr_ref>`: `ncr-writeup` writes it at step 2, `root-cause-capa` adds the 8D fields at step 6, and the chain adds no row of its own. The register is reported once, at the end. It counts as updated only if a publish returned a URL in that run, and otherwise the reply should say "The Quality Register was not updated: [reason]." It is never reported as shared.